"Approach A: Structure-Based Coordinates" and "Approach B: Visual Estimation" are two methods that the anthropics/skills pdf skill gives Claude for PDFs without fillable fields. Approach A is marked as preferred. It applies when `form_structure.json`, the output of `extract_form_structure.py`, has meaningful labels, meaning text elements that correspond to form fields. Approach B applies when the PDF is scanned or image-based and has few or no labels.